**Reproducing a bug with a token pasted from the logs**

To replay a failed request by hand, an insurance-quote startup's developer copies the paging token from a log viewer that shortens long values. A colleague then offers a token from a test setup under another parent organization. Both attempts fail identically.

The Claude Compliance API's local session list (`GET /v1/compliance/apps/sessions/local`) and local session messages endpoint (`GET /v1/compliance/apps/sessions/local/{session_id}/messages`) cover sessions run on users' machines. Neither can decode a `page` token that was truncated or altered after storage, issued by a different endpoint, or issued under a different parent organization. Each answers with a 400 `invalid_request_error`:

```text
The page parameter is not a valid cursor for this request.
```

For a faithful replay, take the complete `next_page` value from the previous response and send it unmodified to the endpoint that issued it, and for messages, the same session.